**What is Anthropic.GoogleCloud, and is it the Vertex package?**

*Hi all, slightly confused here. I'm putting together a list of the C# packages that Anthropic ships, and I have Anthropic.GoogleCloud and Anthropic.Vertex on it. Should I merge those into one line?*

Keep them as two lines. `Anthropic.GoogleCloud` is the Google Cloud provider package of the Anthropic C# SDK, while `Anthropic.Vertex` is the Vertex AI provider package. They are separate packages within the anthropics/anthropic-sdk-csharp workspace.

Your full list should have seven entries: those two plus `Anthropic` (the core SDK), `Anthropic.Bedrock`, `Anthropic.Foundry`, `Anthropic.Aws` and `Anthropic.Mcp`. If you also track versions, note that `Anthropic.GoogleCloud` has its own changelog, distinct from the one for `Anthropic.Vertex`.